"How much do I have, and what is it in?" Amira, a freelance translator with uneven income, asks herself this at the end of every month before she plans her spending. Her investments sit with Webull, and she already uses Claude for work. The Webull plugin for Claude connects her Webull account to Claude and includes three account tools:

- `get_account_balance`
- `get_account_list`
- `get_account_positions`

The plugin's listing in the Claude marketplace names account balances and positions among the things a user can ask about. After adding the plugin and connecting her account, Amira puts her monthly question to Claude in plain language and stays in the same chat while she does her planning.